For a follow-up question to sit after Claude's previous answer, a C# program appends that answer to its message history before sending the next Claude API request. Each response block exposes its `Json`, and Anthropic's C# SDK wraps that value in a `ContentBlockParam`. The resulting list becomes the content of the assistant entry, whose type is `AssistantMessageParam`.

```csharp
AnthropicClient client = new();
List<MessageParam> messages = [new UserMessageParam { Content = "Name a sorting algorithm." }];
var first = await client.Messages.Create(new MessageCreateParams
{
    Model = "claude-opus-5-6", MaxTokens = 1024, Messages = messages,
});

messages.Add(new AssistantMessageParam { Content = first.Content.Select(b => new ContentBlockParam(b.Json)).ToList() });
messages.Add(new UserMessageParam { Content = "Show it in pseudocode." });
```